Setup time for a geometry-derived estimate, rung 3 of the hours ladder, has to come from somewhere. If the plant has not recorded it, the gap is named, and the operation drops to rung 4 (first principles) unless the estimator provides the setup. The plant's own figures live in a table with six columns: Machine class, Work centers, Cell, Setup hours, Tool change min and Basis. That is the `Machine classes` table, which the `quote-build` skill in Anthropic's Claude for Manufacturing plugin looks for in the `## Plant context` block under `### Machining data`.